**"Project has sessions this API cannot delete"**

"Project has sessions this API cannot delete" is a 409 from `DELETE /v1/compliance/apps/projects/{project_id}` in the Claude Compliance API, and it concerns projects in the new projects experience. Any of these causes it:

* The project holds a session the endpoint cannot delete, for example a thread connected to the owner's computer or a thread session another user owns or started.
* A chat is connected to the owner's computer.
* The project has more than 5,000 sessions.

The refused request deletes nothing. Sessions removed by an earlier request for that project stay deleted.